Stable status applies to turning off thinking (having Claude answer with no up-front reasoning) on every platform that offers it: the Claude API, Amazon Bedrock, Amazon Bedrock (bedrock-runtime), Claude Platform on AWS, Claude Models on Google Cloud in both Anthropic managed and Google managed forms, and Microsoft Foundry. The model rules match across them. Claude Sonnet 5.5 takes `between_tools`, Claude Haiku 5.5 and Claude Opus 5 take `disabled`, and each does so at `high` effort or lower.